**`metadata.user_id` alongside Claude user profiles**

The `metadata.user_id` field is where a platform built on Claude can send an opaque identifier to tell apart people within a company customer. A company customer has one user profile, the opaque ID that represents the whole company. Sending a value in `metadata.user_id` is optional and is done in addition to the profile ID, which still goes on every request for that company.